The GitHub repository at https://github.com/anthropics/commerce-agents is the home of Claude for commerce, Anthropic's open-source blueprint for two agents. One is a shopping agent that customers use inside your app, and the other is a merchant agent for the people running the store. Cloning the repository lets you run both agents locally. It also holds the setup instructions and the safety documentation. Treat the code as a reference implementation to fork and adapt, because Claude for commerce is neither a supported product nor a hosted service.